Auto mode in Claude Code, where a classifier model reviews actions for you, changes how `permissions.blockReadsOutsideWorkingDirectories` (v2.1.257 or later) behaves. On a direct connection to the Anthropic API with server-side review, the classifier reviews both file-reading commands and commands the shell parser can't trace, rather than prompting you. Unsandboxed retries are the exception. The same handling can also apply in plan mode while the classifier reviews commands.